**Q: I pictured the self-hosted Claude Managed Agents server dialing out to each worker to push jobs. Is that how it works?**

The direction is the opposite. Workers are the programs that take work from the server and run the agent's shell and file tools in your sandboxes. They connect to the server, as your applications do, and the server never opens a connection to a worker.

With each piece of work that it hands a worker, the server includes a token that it generated itself. That token is one of three kinds of credential that the server accepts. The other two are credentials that you set or created and credentials that your identity provider issued.